A hospital pharmacist prepares a monthly briefing for colleagues on new findings about anticoagulants. Keeping up means scanning many tables of contents, and she wants a faster way to see what has recently been published in her area.

Getting information on the latest research in a particular field of medicine or pharmaceuticals is a common use of the Scholar Gateway connector in Claude. Scholar Gateway (Beta), from Wiley, searches current literature from Wiley journals and research databases and returns evidence-backed answers with verifiable citations and DOI links. After connecting it through Settings > Connectors, clicking "Connect" and authenticating with her Wiley account, she can ask Claude about recent anticoagulant research and check each cited paper. A Wiley subscription is required, and because the Beta covers Wiley content only, other publishers' studies are not yet included.